The Earnings Analysis Skill in Claude for Financial Services creates professional equity research earnings update reports that analyze quarterly results for companies already under coverage. It is built for fast turnaround and focuses on beat/miss analysis, key metrics, updated estimates, and a revised thesis. The output is an 8-12 page document of 3,000-5,000 words, including summary tables and charts. Suggested data sources are earnings call transcripts (Aiera), investor presentations (Daloopa, Aiera), and public company fundamentals (FactSet/CapIQ/Daloopa). The Skill is in research preview and reached through a waitlist.